**The `outputStyle` setting in Claude Code**

`outputStyle` is the settings key that activates a Claude Code output style, a saved set of instructions that changes Claude's role, tone, and output format. Set it in `.claude/settings.local.json`, with the style's name as the value:

```json
{"outputStyle": "Explanatory"}
```

This settings route is an alternative to activating the style in the CLI through `/config` or `/output-style <style>` (the latter needs Claude Code v2.1.269 or later).